**`cannot create or write to base directory`**

`cannot create or write to base directory` is the error a Claude Code self-hosted runner (v2.1.225 or later) exits with at startup when it can't create or write to `--base-dir`, which defaults to `/workspace`. Fix the directory's ownership or point `--base-dir` at a writable path. A different message, `[runner:fatal]` saying the base directory check timed out, means the directory sits on a hung NFS or CSI mount, so check mount health rather than permissions. Self-hosted environments, which run cloud sessions on your own runners, are in public beta on Team and Enterprise plans.